Farida builds internal software for a law office and has just added a document-reading tool, `read_doc_contents`, to her Python MCP (Model Context Protocol) server. She wants to call it once with a known file and look at what comes back.

The MCP Inspector, the browser-based tester included in the Python MCP SDK, handles a single call like this. After starting it with `mcp dev mcp_server.py` and connecting to the server, she follows these steps in version 2 of the inspector:

1. Open the Tools tab and select `read_doc_contents`.
2. Enter a document ID in the `doc_id` field, such as "deposition.md".
3. Click Execute Tool.
4. Check the results for success and for the output she expected.

Any other tool on her server is tested the same way, using its own input fields.